Every few minutes, a sync job written by Mei-Ling for a tutoring company downloaded the complete text of each saved student-progress note and compared it, character by character, with a local copy. Most notes had not changed, so most of the downloading was wasted.

The `BetaManagedAgentsMemory` object of the Claude API's beta memory endpoints makes that comparison unnecessary. Under `view=basic`, its `content` field is `null`, but `content_size_bytes` and `content_sha256` are always set. Those two fields let a client notice a change without fetching the text.

```
GET /v1/memory_stores/{memory_store_id}/memories/{memory_id}?view=basic
```

Mei-Ling keeps the last `content_sha256` she saw for each memory. She requests the basic view, compares hashes, and only when they differ does she retrieve the memory with `view=full`, which is the default for Retrieve a Memory.